Marisol sells hand-poured candles online and keeps meaning to post about them. Each attempt stalls in the same place: she scrolls through her phone looking for a decent picture, gives up, or types a price from memory and later finds it was wrong.

The social-content-engine skill in Anthropic's small-business plugin, published in the GitHub repository anthropics/knowledge-work-plugins, has a Shopify reference aimed at this problem. When Shopify is connected, product photos, titles, descriptions and prices flow straight into design fields and captions. According to the reference, that removes the two steps owners abandon on: hunting for a photo, and retyping a price they then get wrong. To do this, the skill has Claude read the store's products and their variants, so Marisol's candle photos and prices come from her own listings.